**Idempotent Zoom webhook handlers**

An idempotent handler produces the same outcome whether it receives an event once or several times. The Zoom plugin for Claude, in the anthropics/knowledge-work-plugins repository, recommends this design in its webhooks troubleshooting guide because Zoom can retry a delivery and send a duplicate. The method it describes is deduplication: the handler recognizes repeats by event ID or timestamp combined with identifiers from the payload.